**Spending per model and per day**

*My manager asked how much each Claude model cost us last month and whether the spend was steady or bunched up on a few days. Where do I get that?*

The Cost page in the Claude Console, at platform.claude.com/cost, answers both questions. It shows costs for an individual model or for all models combined, and it gives costs for specific months. Select last month and view each model in turn to get the per-model figures. For the second question, the daily cost chart visualizes spending over time, so expensive days stand out. The page is visible to users with the Developer, Billing, or Admin role.